**Q: Can I run Claude Managed Agents on my own infrastructure yet? How do I get in?**

Yes, in private beta. On November 12, 2026, Anthropic announced self-hosted Claude Managed Agents, a way to run Managed Agents (its suite of APIs for building and deploying autonomous agents) in your own environment. That environment can be your own cloud or on-premise. Developers can build agents that work directly in their company's code and internal systems, and then run those agents on infrastructure the company controls. As of the announcement, the way to request access to the private beta was to contact your Anthropic account team.